Tomás runs the scheduling tools for a restaurant group. His Zoom Team Chat bot offers open shifts with two buttons, "Take it" and "Pass". When a server taps one, his app is notified, but his code has nothing to tell it which choice was made.

The team-chat skill in the Zoom plugin for Claude, part of the anthropics/knowledge-work-plugins repository, lists this among its common pitfalls for message cards, the card-like JSON messages of the Zoom Chatbot API. Buttons must include a `value` that the app can route on when it receives an interaction webhook, the notification that a user interacted with the card.

Buttons live in `actions` blocks inside the card's `content.body` array. Tomás gives each button there its own `value`, one for accepting the shift and one for declining, and has his webhook handler branch on that `value`.